**How do I turn off a workload identity federation rule for just one workspace?**

Use the Remove Federation Rule Workspace endpoint of the Claude API. It disables one workload identity federation (WIF) rule for one workspace, and you name both in the URL:

```
DELETE /v1/organizations/federation_rules/{federation_rule_id}/workspaces/{workspace_id}
```

Put the rule's ID in place of `{federation_rule_id}` and the ID of the workspace you want it disabled for in place of `{workspace_id}`. The HTTP method is `DELETE`. Authenticate with an OAuth access token that has the `org:admin` scope, because Admin API keys are not accepted for this call. That token can manage rules whose `oauth_scope` is `workspace:developer` or `workspace:inference`; rules with other scopes may need a Console session.